**Moving a meeting-notes summarizer to Bun and keeping its proxy**

A small team ports its meeting-notes summarizer from Node.js to Bun. The old code built a `ProxyAgent` from `undici` so that Claude requests passed through a proxy on port 8888, and the developer wonders what the equivalent is.

Proxy settings in the Anthropic TypeScript SDK (`@anthropic-ai/sdk`) are runtime-specific. They always go in `fetchOptions`, the object of custom `fetch` settings, but the field differs. On Bun, the field is `proxy`, and it takes the URL as a plain string:

```typescript
const client = new Anthropic({
  fetchOptions: {
    proxy: "http://localhost:8888"
  }
});
```

This replaces the `dispatcher` field and the agent object from the Node.js version. Substitute the address of the real proxy for `http://localhost:8888`. The SDK supports Bun 1.0 or later.